Developers at a nursing-home operator report that logging in to Claude Code through the browser stalls on the office network. Noor, the identity administrator, suspects blocked domains. The company uses single sign-on and is preparing for the HIPAA configuration, the Claude Enterprise setting for organizations that handle protected health information under a Business Associate Agreement with Anthropic.

Browser sign-in needs `assets-proxy.anthropic.com`, `hcaptcha.com`, `*.hcaptcha.com`, `captcha.claudeusercontent.com`, and `challenges.cloudflare.com`. Organizations that use single sign-on, like Noor's, also need `sso.claude.com` and `api.workos.com`. She adds `auth.workos.com` if her identity provider's single sign-on settings use that host.

These come on top of `claude.ai`, `claude.com`, and `platform.claude.com`, which handle sign-in and token refresh. Each is allowed as a whole host over HTTPS on port 443, and browser sign-in can need still more hosts.